**Building a retry wrapper for Claude IP allowlist writes. Which 409 and 429 responses can resend the same body?**

Branch on `error.details.error_code` and the status. In the IP allowlist Admin API (beta):

- **409 `ip_allowlist_busy`:** another change to the organization was in progress. Wait a few seconds and resend.
- **409 `ip_allowlist_version_mismatch`:** your `ip_ranges_version` doesn't match the stored list. Read the list again, reapply your change and send the result.
- **429:** you're over a rate limit. Wait for the time given in the `retry-after` header.

Each organization gets 300 reads and 60 writes per minute on these endpoints, separate from the limits of other Admin API endpoints. A write that changes nothing still counts toward the 60.